**Surely Claude needs to see the latest exchange to write a good summary, so I include everything in the compaction call and it leaves the end intact. Correct?**

That won't preserve the end. In an on-demand compaction request (beta, header `compact-2026-09-04`), the Claude API summarizes every message it is sent. Pass the full history and the latest exchange is folded into the summary along with the oldest one.

Keeping a tail of recent turns word for word, known as keep-tail compaction, works by omission. Put only the older turns in the compaction request's `messages` and hold the recent turns back. When the compaction block containing the summary comes back, place it in front of the turns you withheld and continue from there.